Why would an agent breeze through a clinic's appointment form, then stumble on the little arrow that opens a folder list? A practice manager testing one wants to know which parts of her software to worry about.

Size is the pattern. Anthropic's guide "Best practices for computer and browser use with Claude" (May 13, 2026), covering Opus 4.6, Sonnet 4.6, Haiku 4.5 and Opus 4.7, says click accuracy degrades as targets get smaller. Large and medium elements, namely buttons, input fields and standard menu items, are reliable across all resolutions within the safe zone. The challenge lies with small and tiny targets: checkboxes, system tray icons, dropdown arrows, small toggle switches and tree view expand/collapse buttons.

Her folder arrow falls in the second group. For applications that click such targets frequently, the guide suggests zoom, larger targets, keyboard alternatives and attention to source image resolution.